**Q: I'm working through Claude Academy's AI Capabilities and Limitations course. Where does all the material about knowledge gaps fit into the 4D framework?**

It connects to Delegation. The course treats knowledge unevenness, meaning that an AI model is well-stocked on some topics and thin on others, as core to that part of the 4D framework. Knowing which is which points you to one of three choices for a given task: hand it off to the model, supply the context yourself, or go elsewhere. For example, a task resting on mainstream, well-documented, stable knowledge is a candidate for handing off, while one that depends on a regional regulation or a recent change calls for your own context or a different resource.